**Switching the target from accuracy to latency**

*Accuracy on our Claude app's eval has plateaued after a long hill-climb. Latency looks improvable. Can I point the loop at it myself, and how would that round be set up?*

Ask first. Whoever set the original goal may consider the work done, so retargeting needs their approval. With a yes, choose the guardrail metric or perf field that has the most headroom and hasn't been tried. If latency fits that description, run another round with the analyzer (the subagent that reads failures) pointed at it, under the constraint that it must not regress what was already won, which here is accuracy. The loop stops when no metric has obvious room left. Alternatively, report the best result so far and ask how to proceed.